An administrator in a Claude Enterprise organization who holds an ID starting with `plugin_` and wants the record behind it places that string at the end of the path `/v1/organizations/plugins/` and sends a `GET` request. What comes back is a single Plugin object for that ID. This operation of the Claude API is called Get Plugin, and the ID fills its `plugin_id` path parameter. Claude Platform (Claude Console) organizations and organizations with HIPAA readiness enabled have no access to the Plugins API that contains it.